# Taskaid: a shared workspace for tasks and day plans

Taskaid is a personal workspace for task management and day planning, listed in the Claude marketplace. Its defining trait is that it is shared: every assistant that a person connects to Taskaid works from the same workspace. The listing describes it as a "Personal workspace for task management and day-planning between you and your agents, so work continues across conversations and assistants". In practice, a piece of work begun in one chat, or begun with a different assistant altogether, picks up where it stopped.

Claude's role, once Taskaid is connected, has three parts. It can record tasks at the moment they arise in a conversation. It can locate those tasks at a later point and bring them up to date. It can also maintain the plan for the day so that the plan stays current.

Access is granted through OAuth, the sign-in method that Taskaid uses for Claude. The user approves the access that Claude receives, and the same user can end the connection whenever they choose from the Settings in Taskaid.

One limit applies to every tool the connector offers: none of them deletes anything. That rule comes with a caveat, however. A save can replace content that already exists, specifically a note or a day's plan. A task will not be removed by Claude through this connector, but the wording of a note or the contents of a plan can be overwritten when Claude saves a new version.